For a tutoring app, Nadia wants a timeline panel that shows when a student sends a question, when the agent delegates to a helper agent, when the history is about to be condensed, and when the work stops. Her prototype guesses these moments by scanning printed output.

Hooks in the Python Agent SDK report them directly. A hook is a callback that the SDK runs at a named event. `UserPromptSubmit` is called when a prompt is submitted, which covers the student's question. `SubagentStart` is called when a subagent starts and `SubagentStop` when it stops. `PreCompact` runs before message compaction, and `Stop` is called when stopping execution. `Notification` is called for notification events, which gives her panel one more kind of entry. All six names belong to the Python SDK's `HookEvent` type.